Because bankers scan for numbers, S&P Global's tear-sheet skill gives deal values their own column in the IB/M&A tear sheet and forbids folding them into Notes or Rationale text. That column, Deal Value ($M), sits after Date and Target / Divested and before Type (Acquisition / Divestiture) and Rationale. An empty search produces the line "No disclosed transactions in the last 5 years." The skill's reference file `ib-ma.md`, in the GitHub repository anthropics/financial-services, titles this table Company's Own Transactions.